Most of the checklist is ticked for a car-rental firm's damage-report agent, whose relay won't accept calls that deliver answers in pieces. The relay and its proxies now wait longer, the provider has been changed, and the developer needs the last edit.

On a self-hosted Claude Managed Agents server, that edit is setting `inference.gateway.streaming` to `false` and then applying the change. It is the final step in turning off streaming, and it relies on two earlier ones:

- The read timeouts of the model gateway, which relays model calls, and of its proxies match `limits.model_call_timeout` (20 minutes by default).
- The server uses the `gateway` provider. A server that came from another provider needed settings that `gateway` doesn't accept, such as `inference.model_fallback`, removed before the switch, or it won't start.

With the `bedrock-invoke` and `vertex-raw-predict` formats, the setting is already off by default.